**Setup sheet: matching the conditions of Anthropic's subagent test on Claude Managed Agents**

Use this sheet to see how close your own coding agent is to the configuration Anthropic ran from October 21 to 23, 2026, on 134 repository coding tasks graded by hidden tests.

1. **Orchestration.** The test used Claude Managed Agents multiagent orchestration, type `multiagent_20261001`. An orchestrator is the agent that hands work to subagents. One predefined agent served as the subagent, and inline agents and dynamic workflows were off.
2. **Models.** Claude Opus 5.5 orchestrated and Claude Haiku 5.5 did the subagent work, both at `medium` effort. Effort trades intelligence for latency and cost within one model, and `medium` is Claude Opus 5.5's default.
3. **Thinking.** No thinking option was set. The default applied: thinking on, with the model deciding when to use it.
4. **Tools.** The platform's built-in tools were replaced for every agent by two custom ones, a shell and a file editor, running in each attempt's own sandbox.
5. **System prompt.** The subagent setup ran both with a 113-word delegation prompt as the orchestrator's system prompt and with no added prompt.

Results under those conditions:

| Configuration | Passed | Per attempt | Per passed attempt |
| --- | --- | --- | --- |
| Opus 5.5 alone, `medium` | 72.1% | $4.78 USD | $6.63 USD |
| Subagents, no added prompt | 68.8% | $3.35 USD | $4.86 USD |
| Subagents, delegation prompt | 67.9% | $3.27 USD | $4.81 USD |
| Opus 5.5 alone, `low` | 63.0% | $1.84 USD | $2.92 USD |

The two subagent rows are close. The solo rows mark the extremes: `low` was 62% cheaper than `medium` (95% interval 59% to 64%) and passed 9.1 points fewer (5.0 to 13.3).